**Direct tool calling in an MCP host**

Direct tool calling makes every tool invocation a round trip in a Model Context Protocol (MCP) host: the model generates a tool call, the client executes it, and the full result flows back into the model's context. When a task chains several tools, for example reading a document, transforming it and writing it somewhere else, each intermediate result passes through the model. That consumes tokens and adds latency, even when the model has nothing to do with those results.